# How to prepare data for DestVI deconvolution

DestVI is the scvi-tools method that estimates cell type proportions at each spot of a spatial transcriptomics dataset. The scvi-tools skill in Anthropic's bio-research plugin prepares two datasets for it, one spatial and one single-cell, as follows.

**1. Import the four prerequisite libraries.** The skill's spatial workflows use scvi, scanpy, squidpy and numpy.

```python
import scvi
import scanpy as sc
import squidpy as sq
import numpy as np
```

**2. Load and filter the Visium data.** Compute quality control (QC) metrics, keep only the spots whose `n_genes_by_counts` is above 200, and copy the counts into a layer. The skill's resolVI workflow opens with these same operations.

```python
adata_spatial = sc.read_visium("spaceranger_output/")
sc.pp.calculate_qc_metrics(adata_spatial, inplace=True)
adata_spatial = adata_spatial[adata_spatial.obs['n_genes_by_counts'] > 200].copy()
adata_spatial.layers["counts"] = adata_spatial.X.copy()
```

**3. Load the single-cell reference.** Two requirements apply to it: it must hold raw counts, and it must carry cell type annotations. The skill reads the annotations from `obs['cell_type']` and stores the counts in a layer of the same name as before.

```python
adata_sc = sc.read_h5ad("reference_scrna.h5ad")
print(adata_sc.obs['cell_type'].value_counts())
adata_sc.layers["counts"] = adata_sc.X.copy()
```

**4. Reduce both datasets to their shared genes.** DestVI requires gene overlap between the reference and the spatial data. Intersect the gene names, then subset both AnnData objects (the data containers `adata_sc` and `adata_spatial`) before training any model.

```python
common_genes = adata_sc.var_names.intersection(adata_spatial.var_names)
adata_sc = adata_sc[:, common_genes].copy()
adata_spatial = adata_spatial[:, common_genes].copy()
```